**The key advantage of MCP resources**

Resources in the Model Context Protocol (MCP) are data that a server exposes and that an application includes directly in a prompt. Their key advantage is efficiency. When the contents of a document such as `report.pdf` are already in the prompt, Claude receives them immediately. No additional tool calls are needed for Claude to access the information.